`RIVET_CLIENT_ID` and `RIVET_CLIENT_SECRET` are `.env` keys defined in the Rivet SDK environment variable reference of the partner-built Zoom plugin for Claude. They hold the OAuth or product client ID and client secret used by a Rivet module. Of all the keys listed, only these two are marked as always required. To get the values, open your app in the Zoom App Marketplace, go to Basic Information, and copy the Client ID and the Client Secret.

```env
RIVET_CLIENT_ID="..."
RIVET_CLIENT_SECRET="..."
```